The scope of a task budget on the Claude API is one agentic turn, for which "agentic loop" is another name. A turn consists of everything Claude does in response to a single user message that carries no tool results. It is not tied to one API call, because a turn can extend over several requests. A task budget is an advisory token total, available in beta with the header `task-budgets-2026-03-13`.